**Telling apart the causes of a 403 in a Zoom integration**

Three different problems share the 403 status in the common-errors table of the authorization-patterns reference, part of the partner-built Zoom plugin for Claude. An operation reserved for admins calls for an admin account and appears as `access_denied`. A user without access to the resource calls for a check of that user's permissions and shows up as `forbidden`. A token that lacks a scope the operation needs calls for requesting additional scopes, and its error name is `insufficient_scope`.